**Responded to the case, but it's still open: can the bucket swap begin?**

Responding is only half of the requirement; the platform also waits for closure. A platform on Claude Models on Google Cloud (Google managed) with unresolved Safety Cases (possible misuse found by automated review) in a bucket holds off on the remaining work until they have closed. It must also plan to keep that bucket working after the swap, up to its expiry. Clearing the open cases is the first step in replacing an Enterprise Frontier Safeguards (EFS, beta) bucket.